Platform coverage for async tools, the Messages API feature for answering a slow Claude tool call first and sending its outcome later, is stable across the Claude API, Amazon Bedrock, Claude Platform on AWS and Microsoft Foundry. It is also stable on Claude Models on Google Cloud, in both the Anthropic managed and Google managed forms. Amazon Bedrock (bedrock-runtime) has two limits: async tools work through InvokeModel only, not Converse, and they are unavailable in AWS GovCloud. The supported models differ between platforms.